Mean cost per question came to 0.95 for claude-fable-5 and 0.64 for claude-sonnet-5 when the models could request magnified crops, against 0.08 and 0.02 when they could not. The figures reflect public API prices, with claude-sonnet-5 at its introductory price, and they leave out the grading judge. They were taken on 2026-07-19 from a 30-question usage sample of Surge AI's Chartography chart-reading benchmark, in the evaluation of the Claude Cookbook zoom tool.